A freelance developer has just been hired to add several Zoom features to a client's product and wants one place that shows what kinds of Zoom integration work are already mapped out, before reading any single guide in depth.

The partner-built Zoom plugin for Claude, in the GitHub repository anthropics/knowledge-work-plugins, has such a list. Its `zoom-general` skill, a cross-product Zoom reference, contains a "Complete Use-Case Index". Every entry is a link to a guide in the skill's `use-cases/` folder, followed by one line saying which Zoom integration task that guide covers. A typical entry reads:

```
- [Meeting Bots](use-cases/meeting-bots.md): build bots for meeting join, capture, and real-time analysis.
```

The developer can scan those one-line descriptions, match each client request to an entry, and open only the guides that fit.